**Someone's Rust snippet passes a bare `16000` when building a Claude request. What is that number, and how do I get the answer out afterward?**

It is `max_tokens`, the third argument of `MessageCreateParams::new` in the beta Anthropic Rust SDK, following the model ID and the messages. You send the params with `client.messages().create(&params).await?`, and `message.text()` on the result gives the text of the reply.

```rust
use anthropic::Client;
use anthropic::types::messages::{MessageCreateParams, MessageParam};

#[tokio::main]
async fn main() -> anthropic::Result<()> {
    let client = Client::from_env()?;
    let params = MessageCreateParams::new(
        "claude-opus-5-6",
        [MessageParam::user("What is the capital of France?")],
        16000, // max_tokens
    );
    let message = client.messages().create(&params).await?;
    println!("{}", message.text());
    Ok(())
}
```

The program needs the `anthropic` crate and `tokio` with the `macros` and `rt-multi-thread` features.